The earnings-analysis skill in Anthropic's anthropics/financial-services repository warns in its Data Collection phase that training data is outdated. It tells Claude to complete four steps in order before starting. First, write down today's date. Second, run a web search for "[Company] latest earnings results". Third, confirm that the earnings release is within the last 3 months. Fourth, verify that the transcript date matches the release date. If the dates don't match or are more than 3 months old, Claude is to search again.